Allis Yao, co-founder of the Claude-powered code review platform cubic, described how the company asks to be judged: "We tell customers to do a two-week free trial and compare us against competitors." In Anthropic's case study on cubic, she said that "The real data is when people choose to buy us over other tools." On quality, Yao said cubic was catching more bugs with fewer false positives.